`forceLoginMethod` restricts the account type for Claude Code logins, and its value also affects the keyless Console sign-in. When any settings file sets it to `"claudeai"`, Claude Code stops offering the keyless Console sign-in in the sessions that file applies to. Setting only `"console"` leaves a path open, since people can still reach the keyless sign-in after a failed login.

```json
{
  "forceLoginMethod": "claudeai"
}
```